**Q: Our VP wants to judge the agentic coding pilot by how many lines of code get written. Is that a good measure of return?**

On its own, no. Anthropic's article "How to scale agentic coding across your engineering organization" cautions that lines of code written captures activity but not necessarily value, and it describes teams tracking multiple indicators beyond that count. The VP is right to want a measure, though. The article says pilots need clear success criteria, and it calls "How do we measure ROI?" a central question for driving adoption beyond early enthusiasts. ROI here means return on investment.